To work with the egress gateway, a self-hosted Claude Managed Agents server needs three values alongside `egress.gateway_enabled: true`. Sandboxes need a `host:port` for the gateway's proxy port, supplied in `egress.gateway_proxy_address` (`CMA_EGRESS__GATEWAY_PROXY_ADDRESS`). The gateway presents a key to the server, and the file containing it is named in `egress.gateway_key_file` (`CMA_EGRESS__GATEWAY_KEY_FILE`). The gateway's certificate authority has a PEM certificate, whose path goes in `egress.ca_cert_file` (`CMA_EGRESS__CA_CERT_FILE`). All three are mandatory.